**Q: A colleague sent me anthropics/cwc-long-running-agents. I assume it's a supported Anthropic harness that I can drop into production and send pull requests to?**

No, on both counts. The GitHub repository anthropics/cwc-long-running-agents, titled "Harness Primitives for Long-Running Claude Agents", was built as the take-home for the Long-Running Agents station at Code with Claude 2026. Its README says in bold, "These are example ingredients, not a turnkey harness." It also labels the repo an event demo that is not maintained and does not accept contributions. The intended use is to read the example hooks and the evaluator subagent, see how each mechanism works, and copy or adapt the pieces that fit your own project.